**One request or two to switch off a key and relabel it?**

*During key rotation I want old Claude API keys disabled and renamed so nobody confuses them with current ones.*

A single request handles it. In the Python SDK, the Admin API method `client.beta.organization.api_keys.update` accepts both `status` and `name`. Setting `status="inactive"` turns the key off, `name` renames it, and the two can go in together:

```python
client.beta.organization.api_keys.update(
    "apikey_...", status="inactive", name="New Key Name"
)
```

The first argument is the key's ID, which begins with `apikey_`. The `client.beta.organization` accessor is in SDK releases from August 26, 2026 on, and the default client reads an Admin API key from `ANTHROPIC_API_KEY`.